Tool payload clipping applies to the data embedded in `report.html`, the output of Claude Platform's hillclimb eval report tooling. Any tool payload larger than 24 KB is cut down in that embed instead of being included whole. The clipped payload comes with a pointer to the trace file, so a reader of the report knows where to look next.